Sounding human and taking on the preacher's "voice" are the qualities that customers of a sermon-to-content tool noticed after it moved to Claude, according to the company's CTO. He said the choice rested on Claude handling theological ideas better, in text that did not read as robotic or as obviously AI-written. The CTO is Andy Waters of Pulpit AI, who had proposed trying Claude; Anthropic's case study names Claude Sonnet as the model Pulpit AI integrated.